**I'm a paralegal and not at all technical. If our firm hooks MyCase up to Claude, will I need to learn special commands to get case information out of it?**

No special commands are needed. The 8am MyCase plugin, which connects 8am's MyCase legal practice management software to Claude, is meant for attorneys and staff asking in plain language. You can ask Claude to look up a matter, give you a summary of a case, check tasks and deadlines, or review the calendar. You can also ask it to find case documents and read them. One condition applies to documents: text extraction and searching inside document content depend on which MyCase plan your firm has. Claude will also only reach what your own MyCase user is permitted to see.